A junior developer will have to explain a refactor at tomorrow's review, though Claude did most of the work. She wants something to study and a way to check that she really follows it. In "A field guide to Claude Fable 5: Finding your unknowns," dated July 6, 2026, Anthropic's Thariq Shihipar shares the example prompt for his quiz pattern:

```
I want to make sure I understand everything that's happened in this change. Give me an HTML report on the changes for me to read and understand with context, intuition, what was done, etc. and a quiz at the bottom on the changes that I must pass.
```

The request has two parts: an HTML report covering context, intuition and what was done, then a quiz at the bottom. Shihipar uses it because diffs alone give him a light understanding, and he merges only after a perfect score.